The team behind a podcast transcription service searched its agent's repository for API keys, found none, and declared the cleanup finished. Yet a script in the agent's sandbox still reaches Claude, using an access token read from `ANTHROPIC_AUTH_TOKEN`.

That token belongs in the cleanup. In Claude Managed Agents (beta), the Claude API rejects some calls that come from code in a `limited` cloud sandbox, and credentials other than API keys can also fail on those restricted calls. Migrating calls out of the sandbox therefore covers Claude API access tokens and other Claude credentials along with API keys. The team should rerun its search to include access tokens, Claude Code routine tokens and self-hosted worker credentials, and then apply the same migration steps to the code that uses them.